**Troubleshooting: wrong URL when streaming one subagent in Claude Managed Agents**

*Situation.* A raw HTTP client for Claude Managed Agents (beta) already streams whole sessions over server-sent events (SSE). To follow a single subagent of a multiagent session, the developer copies the session pattern and builds this URL:

```
GET /v1/sessions/{session_id}/threads/{thread_id}/events/stream
```

*Cause.* That is not the StreamThreadEvents path. A subagent's event stream is called a thread, and the two streaming endpoints end differently. A session streams from `/events/stream`, while a thread streams from `/stream` directly after the thread ID:

```
GET /v1/sessions/{session_id}/events/stream                 # whole session
GET /v1/sessions/{session_id}/threads/{thread_id}/stream    # one thread
```

The SDK naming makes the slip easy. In Python and TypeScript the method is `client.beta.sessions.threads.events.stream`, which contains `events` although the REST path does not. Go names it `client.Beta.Sessions.Threads.Events.StreamEvents`.

*Fix.* Remove the `events` segment from the thread stream URL. Keep it when the goal is history: `GET /v1/sessions/{session_id}/threads/{thread_id}/events` is ListThreadEvents, which returns the thread's past events with pagination.

*Further checks.* Confirm the thread ID by calling `GET /v1/sessions/{session_id}/threads` (ListThreads), which pages through the session's threads. Then fetch the thread with `GET /v1/sessions/{session_id}/threads/{thread_id}` (GetThread) and look at its `status` and its `agent` snapshot to verify that it is the intended subagent. The same object also holds `parent_thread_id`, `stats` and `usage`. Raw requests must send `anthropic-beta: managed-agents-2026-04-01` themselves, along with `anthropic-version` and an API key.